Anthropic's Enterprise Frontier Safeguards (beta) application adjusts its requirements for universities and for public bodies such as government agencies. A public body supplies a government web page naming it and may omit the finance figure, majority owner, and registration details. A private university provides an accreditation ID and may leave out the registration number. A public university gives both the accreditation ID and a government web page naming it, and may omit the finance figure, majority owner, and registration number.